**Q: I run our Claude Enterprise MCP tunnel with Helm and need a second release for a certificate option change. How many replicas should the new one get?**

Pick the second install's `gateway.replicaCount` so that every install of the tunnel, added together, has no more than three tunnel clients. Pods and hosts both count as clients, and one can be refused if the total goes higher.

A default install has two clients, so beside a single default install, set the second install's `gateway.replicaCount` to `1`. If three clients are already running, there's no room yet: lower one install's count and apply that change before you add the second install. You can raise the new install's count later, after the first install is removed.